# Weekly, Monthly and Quarterly Templates in the performance-report Skill: A Comparison

Anthropic's marketing plugin, published in the GitHub repository anthropics/knowledge-work-plugins, includes a performance-report skill that runs with `/performance-report`. It supplies one reporting template for each of three cadences, and each template has its own audience.

| | Weekly marketing report | Monthly marketing report | Quarterly Business Review (QBR) |
|---|---|---|---|
| Purpose | Quick-scan format for team standups | Standard stakeholder report | Strategic review for leadership |
| Number of parts | Four | Seven | Eight |

The weekly report is the shortest. It shows the top 3 metrics with their week-over-week change, 1-2 data-backed bullets on what worked, 1-2 data-backed bullets on what needs attention, and 3-5 action items as the week's priorities.

The monthly report opens with an executive summary of 3-5 sentences. A key metrics dashboard follows, as a table with month-over-month (MoM) and target comparison. The remaining five parts are a channel-by-channel performance summary, campaign highlights and results, what worked and what did not (with hypotheses), recommendations and next month's priorities, and budget spend vs. plan.

The QBR covers quarter performance vs. goals, the year-to-date trajectory, channel ROI (return on investment) analysis, a campaign performance summary, competitive and market observations, strategic recommendations for next quarter, a budget request and allocation plan, and key experiments and learnings.

Budget shows the difference in scope. The weekly template has no budget item, the monthly template compares spend with the plan, and the QBR carries a request for budget and a plan for allocating it.